`autoMode.allow` is a list used by auto mode in Claude Code, and it can include the entry `"$defaults"`. Claude Code 2.1.316, released on October 31, 2026, changed what happens when that entry is absent. A list without `"$defaults"` no longer removes the built-in rule on scheduled-task prompts.